**Connector call shows a file path instead of content**

*So I was reading through a local session transcript from the Claude Compliance API and hit a connector call. I expected the full text going in and out, but there's just a file reference and a little snippet. Did my export break?*

Your export is fine. When connector text is kept in a file, the local session messages endpoint for Claude Enterprise organizations doesn't return that text with the connector call. The two sides appear like this:

* **The call:** its `input` contains only a reference to the file.
* **A saved result:** it contains only the file's path plus a short preview.

Treat the snippet as a preview and not as the whole result. This limit concerns connector text that is kept in a file.